A last-value parser extracts prompt-requested JSON from the `text` blocks of a Claude Sonnet 5.5 response. This Python version attempts a parse at every `{` or `[` and skips past any value that parses, so nested values aren't counted separately:

```python
import json

def last_json_value(text):
    decoder = json.JSONDecoder()
    last, i = None, 0
    while i < len(text):
        if text[i] in "{[":
            try:
                last, i = decoder.raw_decode(text, i)
                continue
            except json.JSONDecodeError:
                pass
        i += 1
    return last
```

It returns one value. For multi-value answers, such as one record per line, keep the last run separated only by spaces, commas or line breaks.